Pulling a prospect's name, email, plan and demo request out of a message takes two steps with the Claude PHP SDK: declare a class for those four fields, then send its class name under the `format` key of `outputConfig`. That turns on JSON outputs, so Claude answers with JSON following the class. Because an unsuccessful parse yields `null` or an error array, the object from `$message->parsedOutput()` is used only inside an `instanceof` check.

```php
use Anthropic\Lib\Concerns\StructuredOutputModelTrait;
use Anthropic\Lib\Contracts\StructuredOutputModel;

$client = new Client();

class ContactInfo implements StructuredOutputModel
{
    use StructuredOutputModelTrait;

    public string $name;
    public string $email;
    public string $plan_interest;
    public bool $demo_requested;
}

$message = $client->messages->create(
    maxTokens: 1024,
    messages: [['role' => 'user', 'content' => 'Ana Ruiz, ana@example.com, asks for a demo of the Enterprise plan.']],
    model: 'claude-opus-5-6',
    outputConfig: ['format' => ContactInfo::class],
);

$lead = $message->parsedOutput();
if ($lead instanceof ContactInfo) {
    echo $lead->name;
}
```